A managing partner at a mid-sized asset manager knows that her competitors use AI too, and she wonders why some seem to get far more out of it. Anthropic's guide "The AI investment firm" says that most investment firms now use AI, and that the firms getting the most from it organize their work around six best practices. They record baselines. They test agents on the team's work. They write down methods as skills, meaning sets of instructions that Claude follows much like an employee would. They redesign roles for human-agent work. They have Claude write the code for calculations that must be exact. Finally, they switch to a new model once it matches the current one on evals, the scored tests built from the team's real work. The partner can check her own firm against that list of six.